The round-trip workflow in Figma starts with copying a design from Figma Design into Figma Make, continues with generating a working prototype, and ends on the design canvas, where teams iterate and compare explorations side by side. How much better this loop became was "a very happy surprise" to Figma CEO Dylan Field, as quoted by Anthropic. The model he credited, and praised as "a very impressive model" for planning ahead and reasoning about complex codebases, was Claude Sonnet 4.5.